Plugins in Claude Cowork bundle skills (instruction files for repeatable tasks) and connectors (links to work systems such as Slack or Jira) so that teammates have what they need to get started. They are also how an admin distributes the organization's standard set across roles. A user can ask Claude to find plugins for their role, or ask Claude to bundle their own connectors and skills into a custom plugin to share with the team.